A patch-advisory writer at a verified organization files each model reply straight into a ticket. It ran that way on Claude Mythos 5, the successor to the invitation-only `claude-mythos-preview`, and nobody wrote a path for the model declining. A pull request now changes the model to `claude-mythos-5-1`.

The gap was harmless before because Claude Mythos 5 ran no safety classifiers, so `stop_reason: "refusal"` does not occur on it. The stop reason is the response field that says why generation ended. Claude Mythos 5.1 runs safeguards that depend on the organization's access program, so a refusal is possible.

Before merging, the team should check `stop_reason` on every response and send refusals to an analyst instead of filing them as advisories. For new work, `claude-mythos-5-2` is preferred where the organization has access, and it can also return `refusal`.